**Comparison: the server and the skill in the Chattermill plugin**

The Claude marketplace carries a plugin called Chattermill, which connects an AI agent to Chattermill customer feedback. Two parts are included in it, a server and a skill, and its listing describes each of them in different terms.

| | Server | Skill |
|---|---|---|
| Name | Chattermill MCP server | chattermill-best-practices |
| Kind of component | An MCP (Model Context Protocol) server, which connects an agent to an outside service | A skill, which is guidance that an agent can use for a kind of task |
| What the listing says about it | Users sign in with their Chattermill account | It covers discovery, filters and deep links back into the app |

For the Chattermill MCP server, the detail that the listing gives concerns access. The account used for signing in is the user's Chattermill account.

For chattermill-best-practices, the listing describes subject matter instead. Discovery is one topic and filters are another. The third is deep links, meaning links that point to a particular location within an application, and here they lead back into the Chattermill app.

The distinction helps in sorting questions about the plugin. A question about which account to sign in with concerns the MCP server, and the answer is a Chattermill account. A question about filters, about discovery or about linking back into Chattermill falls under the topics of the chattermill-best-practices skill. Both components belong to the one plugin, whose stated purpose is to connect an AI agent with the customer feedback in Chattermill.